To receive a participant's raw video on the Zoom Meeting SDK for Linux, a bot needs a renderer, a resolution and a subscription tied to that participant's user ID. The partner-built Zoom plugin's Meeting SDK Linux scenarios guide does these in that order, choosing `ZoomSDKResolution_720P` and passing `RAW_DATA_TYPE_VIDEO` as the data type:

```cpp
IZoomSDKRenderer* video_renderer;
createRenderer(&video_renderer, new VideoRecorderDelegate());
video_renderer->setRawDataResolution(ZoomSDKResolution_720P);
video_renderer->subscribe(user_id, RAW_DATA_TYPE_VIDEO);
```

The object carrying the last two calls is an `IZoomSDKRenderer*`, obtained from `createRenderer` together with the frame-handling delegate.